Priya runs hiring for a small furniture maker. Her job openings, applicants and follow-up tasks already live in Teamtailor, and she would like to ask about them in plain language instead of clicking through screens. She also wants to know whether she would need a new account to do so.

The Teamtailor plugin, listed in the Claude marketplace, fits this need. It lets users chat with their Teamtailor recruitment data, which covers jobs, candidates, pipelines (the stages that applicants move through) and todos. No separate account is involved: according to its listing, the plugin works with the user's existing Teamtailor account and respects that user's permissions. Priya adds it through the "Add to Claude" button on the listing, and her conversations then draw on the same Teamtailor account she already uses, under the permissions that her user has there.